# Timeline of a Request Through the Linear Bridge, Event by Event

The Linear × Claude Managed Agents bridge, a quickstart in the anthropics/claude-quickstarts repository under `managed-agents/linear`, handles a request through a sequence of events. It is stateless and has no database, so routing information travels in the session's metadata.

**1. Linear calls the bridge.** A user `@mention`s the agent in an issue or assigns the issue to it, and an `AgentSessionEvent` arrives.

**2. A session begins.** The bridge creates a Managed Agents session and gives it the routing metadata, `linear_session_id` and `linear_org_id`.

**3. The work is handed over.** The ordinary event here is `user.message`. With the optional Outcomes extension, `user.define_outcome` is sent in its place, which starts an iterate loop graded by a rubric.

**4. The agent runs.** If the optional Custom tools extension has been added, tools can execute on the host side during the run. That exchange uses two events, `agent.custom_tool_use` and `user.custom_tool_result`.

**5. The session goes idle.** The `session.status_idled` webhook tells the bridge that the run is over.

**6. The answer returns to Linear.** After retrieving the session and reading its metadata, the bridge delivers the reply through `createAgentActivity`.

Outcomes and custom tools are not part of the base bridge. They are among the extensions offered after that bridge works.